When outside counsel, the corporate development team or a board integration update needs the state of a deal's post-closing legal work, the tracker has a designated output for the purpose. It is the flat CSV or markdown table generated by `--export`. The integration-management skill in Anthropic's corporate-legal plugin (claude-for-legal repository) describes this Mode 5 export as its shareable format, suitable for those three uses.